**Questions platform teams ask before enabling the Claude bash tool**

*What is being enabled?*
A tool definition, `{"type": "bash_20250124", "name": "bash"}`, added to a Messages API request. It lets Claude request shell commands, which the calling application then executes and reports back as tool results.

*Does our choice of cloud matter?*
The tool is offered through the Messages API on the Claude API, Amazon Bedrock, Amazon Bedrock (bedrock-runtime), Claude Platform on AWS, Claude Models on Google Cloud (Anthropic managed), Claude Models on Google Cloud (Google managed) and Microsoft Foundry.

*Is it limited to certain models?*
No. All models can use it.

*What is its data handling status?*
Requests to `/v1/messages` with the `bash` tool are eligible for zero data retention, although restrictions apply to Covered Models. They are also eligible for HIPAA readiness.

*Whose machine runs the commands?*
Yours. This is a client-side tool that runs in your environment, so the team should isolate it in a container or virtual machine, under the least-privileged user that can do the work.

*Who keeps the shell alive between turns?*
Your application does. The working directory, environment variables and the rest of the session state are client-side, and carrying them from one turn to the next is your code's responsibility.

*What fixed token overhead should we plan for?*
That depends on the model generation. The definition adds 325 input tokens on Claude 4.7 and later models and on Claude Mythos Preview, and 244 input tokens on Claude 4.6 and earlier models. Neither figure includes the per-model tool use system prompt, which applies whenever a request contains any tool and is counted in addition.